A platform engineer has taken over an agent that a former teammate set up on Amazon Bedrock. The agent is a Claude Managed Agents agent, and before touching anything she wants her Terraform code to report the baseline settings of the toolset that holds its web search, web fetch and write tools.

The Anthropic Terraform provider, which is in public beta, offers the `anthropic_beta_bedrock_agent` data source for this. She supplies the required `agent_id` and reads the `tools` list, which returns tool configurations with every default filled in. The nested schema she needs is `tools.agent_toolset_20260401.default_config`, and it has two attributes:

- `enabled` (Boolean)
- `permission_policy` (Attributes), the permission policy for tool execution

Both are read-only, so the data source reports their values and she cannot set them through it.